**Migration note: retiring hand-tracked agent IDs**

Our Claude Managed Agents prototype was provisioned the one-off way with the `ant` CLI. Someone ran `ant beta:agents create <<'YAML'`, pasted the resulting ID into a wiki page, and applied later edits with `ant beta:agents update --agent-id ... --version N`. Both commands remain valid, but on that route nothing records the IDs for us, and the wiki has been stale twice.

The agent and its environment now live as files that `ant apply` syncs, with IDs stored in `claude-lock.json`. One consequence matters: `ant apply` cannot adopt a resource that was created another way, so the file describing our agent produced a second agent with a new ID. Stop using the wiki ID.

Launch scripts should read the lock file. Each key under `resources` is a file path, spelled as the `ant apply` plan prints it:

```sh
AGENT_ID=$(jq -r '.resources["./agents/summarizer.md"].id' claude-lock.json)
ENV_ID=$(jq -r '.resources["./environments/cloud.yaml"].id' claude-lock.json)
SID=$(ant beta:sessions create --agent "$AGENT_ID" --environment-id "$ENV_ID" --title "Weekly digest" --transform id -r)
ant beta:sessions:events send --session-id "$SID" \
  --event '{type: user.message, content: [{type: text, text: "Summarize X"}]}'
ant beta:sessions:events list --session-id "$SID" --transform 'content.0.text' -r --format json
```

On the third line, `--transform id -r` reduces the response to the bare session ID, so `SID` holds nothing else. The `send` command takes its event inline through `--event`, and `list` prints the text of the session's events. The `beta:` prefix sets the `anthropic-beta` header automatically. This sequence reads results back and does not watch them arrive. Anyone who wants live output must open the event stream before the `send` runs.